To tell Claude how to pull text out of a PDF, an author on Claude Platform can write a short "Quick start" section that recommends pdfplumber and includes this Python snippet:

```python
import pdfplumber

with pdfplumber.open("document.pdf") as pdf:
    text = pdf.pages[0].extract_text()
```

How-to material of this kind counts as procedural knowledge, along with workflows, best practices and other guidance. Its place is the body of `SKILL.md`, the main instruction file in the directory that makes up an Agent Skill.